**Concurrency setting for latency measurements**

Concurrency, the number of eval tasks in flight at once, is held at a fixed value for timed runs when optimizing the latency of a Claude-powered app. It is not raised to the maximum the runner can manage. This is one of the latency optimization rules that override the eval hill-climb loop's own when cutting latency is the goal, and it covers the runs whose timings are used to compare configurations.